**Dagster+ MCP: an overview**

Dagster+ MCP is a plugin listed in the Claude marketplace. Its purpose is to let a user investigate issues in a Dagster+ deployment and take action on them from Claude. The listing describes two kinds of work that the plugin supports, and the first leads into the second.

The first kind is investigation. Through Dagster+ MCP, Claude gains access to run logs and to Insights from Dagster+. With that information available in the conversation, a user can trace failures and spot trends.

The second kind is action. Once a user has found something, the plugin allows three responses without leaving the conversation with Claude: materializing assets, launching or rerunning work, and creating alert policies.

The plugin exposes its capabilities as named tools, and the group concerned with runs shows both kinds of work side by side. Three of these tools have names that begin with `get`: `get_run`, `get_run_logs` and `get_run_alert_notifications`. Two more have names that begin with `launch`: `launch_asset_run` and `launch_job_run`. The run logs that help a user trace a failure therefore have a tool named for them, `get_run_logs`, and the launch tools come as a pair, one named for assets and one named for jobs.